Fetching a resource from a Model Context Protocol (MCP) server in a Python client starts with a URI string that identifies the resource. That string is wrapped in a URL type before it goes to the client session, and the request is awaited:

```python
result = await self.session().read_resource(AnyUrl(uri))
```

Here `self.session()` returns the client's session and `read_resource` sends the request. The wrapper around the string is `AnyUrl`, which comes from pydantic through `from pydantic import AnyUrl`.